**No nested model access under managed settings or managed git**

Under server-managed settings or Anthropic-managed git, Claude Code's self-hosted runner provides no nested model access as of version 2.1.348. This matches how the runner behaved in 2.1.346, and the return to that behavior is labeled a breaking change. The runner option concerned is `--nested-model-access`.